**Following up on work that ran unattended**

Turning an automated run's changes into a pull request, reviewing them first, reading what Claude did, or picking the conversation back up all start the same way: click the run in a Claude Code cloud scheduled task's list of past runs, and it opens as a full session. For housekeeping, meaning renaming, archiving, or deleting that session, use the **⋯** menu next to its title. These scheduled tasks, once called routines, are a research preview.